**Is there a way to see how many people at my company actually use a Claude plugin?**

Yes, on Team and Enterprise plans. Open the plugin's page and look at **Adoption**, the number of people in your organization who used that plugin in the last 30 days.

Keep two limits in mind when you read it. The count updates daily, so it isn't a live figure. It can also run low, because usage from older versions of Claude Code and of the Claude desktop app may not be counted. The page of a plugin that someone shared with you doesn't show the organization figures.